The new-lead-follow-up component of the Zapier for Sales plugin for Claude texts or emails new leads within minutes, according to its marketplace listing. Messages go out through Quo, Twilio, RingCentral or the CRM (customer relationship management system). It also creates follow-up tasks in Follow Up Boss, HubSpot or Pipedrive through Zapier. A user can run it once or have it run for every new lead.